Lars manages the web servers for a language-tutoring site. A developer adding Zoom Video SDK calls in the browser asks him to set two extra response headers, and Lars wants to know whether they are really needed.

It depends on the features in use. According to the known-limitations reference in the Zoom plugin, a partner-built plugin in Anthropic's knowledge-work-plugins repository, some Video SDK Web features require SharedArrayBuffer headers:

```
Cross-Origin-Opener-Policy: same-origin
Cross-Origin-Embedder-Policy: require-corp
```

The same reference adds that, as of v1.11.2, this is elective for basic functionality. On that version the headers are optional if the site needs only the basics, but they remain required for the features that depend on SharedArrayBuffer. Lars asks the developer which features the tutoring calls use; if any are among those, he adds both headers with exactly these values.